**Q: Where does the corporate-legal closing checklist actually live on disk, and what does the file look like?**

The closing-checklist skill in the corporate-legal plugin (Anthropic's claude-for-legal repository) keeps one YAML file per deal at `~/.claude/plugins/config/claude-for-legal/corporate-legal/deals/[code]/closing-checklist.yaml`. The template opens with four deal-level fields, `deal_code`, `target_close`, `signing_date` and `last_updated`, followed by lists such as `conditions_precedent` (IDs like CP-001) and `closing_deliverables` (IDs like CD-001). Each item carries `id`, `item`, `category`, `responsible`, `due`, `status`, `blocking` and `source`:

```yaml
deal_code: "Project Falcon"
target_close: [DATE]
signing_date: [DATE]
last_updated: [DATE]

conditions_precedent:
  - id: CP-001
    item: "HSR waiting period expiration"
    category: "Regulatory"
    responsible: "Buyer counsel"
    due: 2026-04-15
    status: "Filed 2026-03-01, waiting period runs"
    blocking: true
    source: "Purchase Agreement §7.1(a)"
```